Four values are available for describing each system that a plant names during setup: `none`, `file`, `live (custom)` and `live (supported)`. Exactly one of them is written down next to the system's name. In the Claude for Manufacturing plugin, the `onboarding` skill directs Claude to put these entries in the profile under the heading `### Systems`.